A payroll automation routes Claude's requests with a switch on `input.action`. After moving to the new version of the computer use tool, every request falls through to the unknown-action branch.

The shape of the `tool_use` block differs in the `computer_toolset_20260801` toolset. With `computer_20251124`, a click carried these fields:

```json
{"name": "computer", "input": {"action": "left_click", "coordinate": [500, 300]}}
```

With the toolset, each action is a member tool. The action name moves into the block's `name`, and the block gains `toolset_name`:

```json
{"name": "left_click", "toolset_name": "computer", "input": {"coordinate": [500, 300]}}
```

Member inputs have no `action` field, which is why the old switch finds nothing. The agent loop should dispatch on `name` together with `toolset_name`. The remaining input fields, such as `coordinate`, are unchanged, so the code that reads them can stay as it is.